**Q: `go get` in my Claude Code cloud session fails with `unrecognized import path`. The same command works on my laptop. Is my import path wrong?**

Probably not, if it resolves on your laptop. A Claude Code cloud session runs in a cloud environment, and that environment's network access level matters here. In an Anthropic-hosted environment set to **Limited**, `go get` can fail for a Go module that lives on a less common host, for example `go.example.com/mylib`. Two errors you might see are:

- `unrecognized import path`
- `The egress proxy does not look this Go module up`

The remedy is to make Go bypass the Go module proxy for that host. List the host in the environment's **Allowed domains** field and in Go's `GOPRIVATE` variable. Do this only for hosts you trust, since Go skips `sum.golang.org` verification for anything in `GOPRIVATE`.